**Claude as a writing assistant**

Claude, made by Anthropic, writes across different formats and styles. At the short end, it can help draft a text message or an email. At the long end, it can help draft a screenplay or a novel. A person can therefore turn to Claude both for brief everyday correspondence and for extended creative projects.